Priya runs a small tutoring company, and the bot that follows her online lessons keeps dropping off Zoom calls at unpredictable moments. Her developer finds the likely cause in the RTMS webhooks reference of the Zoom plugin, a partner-built Claude plugin at `partner-built/zoom-plugin` in Anthropic's knowledge-work-plugins repository. The reference calls slow webhook responses "The #1 cause of random disconnects."

The failure follows a chain. When the webhook handler takes too long to answer, Zoom assumes the delivery failed and retries it. That retry creates a second connection to the RTMS stream. Only 1 connection is allowed per stream, so the new connection kicks out the first one, which Priya sees as a random drop. The fix is to have the handler respond with HTTP 200 immediately and process the event afterward.